Over-verification and task scope, self-correction, and control of subagents are areas where prompting Claude Opus 5 departs from earlier Opus models. Length is another theme, both the verbosity of responses and the size of written deliverables, and progress updates for users differ too. Developers adapting older Opus prompts to Claude Opus 5 can find these subjects in Anthropic's "Prompting Claude Opus 5".